Requests in one workload, or even in one batch, can carry different `inference_geo` values, and the two values are priced differently: US-only inference on Claude 4.6 and later models costs 1.1x the standard rate that global routing pays. Seeing consumption and spending separated by that geography calls for reporting along the inference geo dimension. Claude Platform provides it for data residency through the Usage and Cost Analytics API.